**Evidence that a runner polls through the Agent Proxy**

If a Claude Code self-hosted runner started with direct API access closed, a recorded poll time is evidence that its polling goes through the self-hosted Agent Proxy, a public beta feature. Look for that time from your own shell, and for an on-demand runner do so during its session. Runners that register directly are outside this check. The value to read is `last_poll_at`, which the runner returns in its `/healthz` response.